Someone who has an agreement to read and hasn't connected any tools to Claude can still get it summarized in plain English, with a list of red flags and a redline showing markup. Connecting Docusign or Gmail is an option, not a prerequisite. This work is done by contract-review, a skill that arrives with the Small Business plugin on Claude's Pro, Max, Ultra, Team and Enterprise plans.